Ben is about to share his screen for a live workshop and wants to notice typos before the audience reads his prompts. On ordinary days he prefers an input box with no underlines, so he doesn't want a lasting change.

Claude Code's `--settings` flag fits, because a `spellcheck` setting passed that way applies to that session only. Ben first makes sure aspell, hunspell, or ispell is on his `PATH`, then saves a small JSON file such as `spellcheck.json`:

```json
{
  "spellcheck": { "enabled": true }
}
```

He starts the workshop session with it:

```bash
claude --settings spellcheck.json
```

Misspelled words in the prompt input are now underlined. If he has no `spellcheck` in user or managed settings, his next launch without the flag returns to the default, which is off.